To approve a tool call from a Bluetooth LE device connected to the Claude desktop app, the device sends a line like the following, and it sends `"decision":"deny"` instead to reject the call:

```json
{"cmd":"permission","id":"req_abc123","decision":"once"}
```

The desktop passes the answer on to the session manager. The `id` is echoed from, and has to be identical to, `prompt.id`. That value comes from the `prompt` object, which also carries `tool` and `hint` and which the Hardware Buddy BLE Protocol includes in a heartbeat snapshot only when a permission decision is needed.